`Variant.diffs` carries two views of the changes made in one version of a hillclimb eval, as stored in the hillclimb/v2 `state.json`. The field is optional.

```ts
diffs?: {
  incremental: [{ rel_path: string, unified_diff: string }],
  cumulative:  [{ rel_path: string, unified_diff: string }],
}
```

In `incremental`, vN is set against vN-1, using `change.patch`. In `cumulative`, vN is set against the baseline, and those diffs are recomputed from snapshots. Entries in both arrays pair a `rel_path` with a `unified_diff`.